**Granting a permission to a plugin's subagent in Claude Code**

Suppose a subagent from an installed Claude Code plugin needs a permission it lacks. Setting `permissionMode` in the plugin's agent file won't help, as Claude Code ignores that field for plugin subagents. One option is to write a rule into `settings.json` or `settings.local.json`. The tradeoff is breadth, because the rule takes effect for the whole session rather than only for that subagent. Such rules go under `permissions.allow`.